mrkdwn, the markup syntax Slack uses, covers code, quotes and lists. The `slack-messaging` skill in the partner-built Slack plugin (anthropics/knowledge-work-plugins) gives these forms:

````
`code`
```code```
> text
- item
• item
1. item
````

Single backticks mark inline code and triple backticks mark a code block. An angle bracket starts a quote. A bulleted list uses either a dash or the bullet character, and a numbered list uses a number followed by a period.